Can the IAM role that writes a Transcript to your Amazon S3 bucket read it back afterward? In customer-owned storage for the Enterprise Frontier Safeguards beta, it can't. Anthropic writes Transcripts under `transcripts/` through a role that may list and permanently delete their versions but has no ability to read one, and that role ends in `transcripts`. Reading a Transcript is equally off limits to the role ending in `review`.